**Q: We're not sure yet whether we want shorter replies from Claude Tag. Can we experiment without making it official?**

Try the rule in memory first. Say "keep replies under six lines" to Claude in the channel, and Claude Tag saves that to memory, its set of notes for later threads, and follows it. Memory can hold a rule, only more loosely than channel instructions do, and formatting or voice rules can live in either place. Once the rule has settled, move it to the channel instructions, which Claude reads in every new thread and which outrank memory. If you lack edit access to the instructions, ask whoever manages Claude Tag for the channel to promote the rule for you.